Customer-managed encryption keys (CMEK) in Claude don't support switching: a workspace or organization that uses a key can't move to a different key or go back to having none. On Claude Platform, you can create a new workspace with a different key, or with no key, and move your traffic to it. On Claude Enterprise, there's no way to change keys or stop using CMEK within the organization.